**Q: My understanding is that you have to write the SQL yourself when using the Snowflake MCP server with Claude. Correct?**

No, that isn't required. The Snowflake MCP server, which appears as "Snowflake" in the Claude marketplace, lets you execute SQL queries using natural language. You state what you want in ordinary words rather than in SQL syntax, and the query is executed on that basis. The marketplace listing presents this as a matter of access: it says the feature makes analytics "accessible to all including business users." That claim about reach belongs to the listing, and business users are the one group it singles out by name.